**A customer wrote to us on Instagram. Can the Conversations & SMS for GoHighLevel plugin answer there, or is it limited to SMS?**

Instagram is covered. The `reply-in-conversation` skill in MakeBox's Conversations & SMS for GoHighLevel plugin writes an answer inside one GoHighLevel conversation, and it can do so by SMS, email, WhatsApp, Instagram, Facebook or live chat. It drafts the reply using the whole thread of that conversation, and it sends the message only after approval. The skill works on one conversation at a time, so it fits the case of answering a single customer who wrote in on any of those six channels.